A Claude Enterprise integration that pulls chats and their messages, files, projects, or session transcripts and metadata through the Compliance API needs the same scope as one that lists organization users, user preferences, or group members: `read:compliance_user_data`. Seeing the user ID of whoever made a Security posture attestation requires more. The Compliance Access Key must hold that scope together with `read:compliance_org_data`, and the endpoint must be one that returns the ID.